**Finding out why a remote worktree was not created (Claude Code Desktop, SSH)**

If the Claude Code Desktop app fails to set up a worktree on the remote host during an SSH session, the place to look for the reason is the details of the error card. Once you know the cause, there are two ways to make another attempt: send a message, or use the **Try again** button. The card for this failure reads `Couldn’t create a worktree on <host>`.